**Speeda connector for Claude**

Speeda is a connector listed in Claude's marketplace at claude.com/marketplace/plugins/speeda. It brings Speeda's business intelligence on companies, industries and markets directly into AI apps and tools. The listing's summary names four kinds of material: standardized company financials, industry reports, expert insights and startup data. Speeda's entry calls this intelligence "trusted" and carries an "Add to Claude" link.